# Five questions a data owner might ask about Enterprise Frontier Safeguards

**Does Anthropic keep our prompts and responses?**
Under Enterprise Frontier Safeguards (EFS), it does not keep them for covered requests. EFS, which is in beta, is Zero Data Retention (ZDR) for eligible organizations that use Claude's most capable models. The data that EFS does write, called Sealed Safety Data, goes to storage that your organization owns.

**Is EFS only a storage arrangement?**
It has two parts. One is customer-owned storage, and the other is review of Safety Cases by people at your own organization.

**Which traffic counts as covered?**
Requests to the Messages API are covered when they are made in a workspace configured for EFS, whichever model they call. Data that a Claude Platform feature stores for its own use is outside the coverage, even when the feature is used inside a Messages API request. Code execution containers, Files API uploads, Batch API results and Claude Managed Agents sessions are examples of such data.

**Since EFS is ZDR, may we send protected health information (PHI) to it?**
No. EFS is not a HIPAA-eligible service, and your Business Associate Agreement (BAA) does not extend to it. PHI must not be sent to any workspace that uses EFS.

**Will our data be used to train Claude?**
Anthropic does not train Claude models on enterprise data unless it has explicit permission to do so.